### A five-dollar ceiling per session

*Finance wants each Claude Managed Agents session held to $5. We already have a watchdog thread that could check spend and send `user.interrupt`. Good enough?*

Use a session budget instead of the watchdog. The platform checks the budget before every model request, which is why it is the preferred way to cap spending over polling usage and interrupting from client code. Budget amounts are in cents, so your limit is `"500"`, not `"5"`.

When consumed list cost reaches the cap, the session pauses and goes idle with `stop_reason: budget_reached` rather than terminating. No event resumes it. To continue, change the budget to a value above the consumed list cost, or remove it with `"budget": null`; an accepted update resumes the paused work automatically.